The condense_part prompt of the Clinical Trial Forecast skill, in Anthropic's anthropics/life-sciences repository, treats a report's Summary part under its own rule. Claude condenses a Summary only by cutting whole bullets or whole sentences of lower load, where load follows the prompt's ranking of where the forecast's uncertainty sits. The sentences that remain are never shortened.